**Can my tool skip its own confirmation step when the agent token has `actor_sub` and `actor_iss`? I took those as the user signing off. Tokens come from self-hosted Claude Managed Agents.**

Don't read them as sign-off. Neither claim means that the caller approved the tool call. `actor_sub` is the subject of the caller that created the session, and `actor_iss` is the `issuer_url` of the `auth.issuers` entry that the caller signed in through.

`agent_identity.actor.enabled`, `true` by default, controls whether the server adds them to a tool call's token. Tokens also omit them when the issuer entry's `subject_claim` names a claim other than `sub` or `oid` and `stable_subject` is `false`.